`inference_geo` set to `"us"` requests US-only inference on Claude Models on Google Cloud (Anthropic managed). It is set on each request that should be US-only. The option carries a 1.1x price multiplier, the same as on the Claude API. The platform's location setting stays `global` regardless. The field in the request body looks like this:

```json
"inference_geo": "us"
```